`headers` and `headersHelper` are the two authentication fields of a Claude Code `url` marketplace source, the source type that links directly to a plugin marketplace's `marketplace.json` file. `headers` is a map of HTTP headers that Claude Code sends when it fetches the file from an authenticated host. `headersHelper` is a command that prints headers, meant for values that are too short-lived to write into `headers`. Using `headersHelper` requires Claude Code v2.1.238 or later.